**Q: Newbie question, sorry. If I link my personal Microsoft account to Claude, does Claude find out my email address, or is the login anonymous?**

The login isn't anonymous, and Claude does receive the address. When you sign in to Claude's Microsoft 365 connector with a personal Microsoft account, the sign-in requests `openid` and `email` in addition to the Microsoft Graph permissions for mail, calendar, files, and so on. As a result, the account's email address is passed to Claude. Your password is handled differently, because the connector doesn't see or store passwords. This applies to personal accounts such as Outlook.com, Hotmail, Live, or MSN, which you can connect on Free, Pro, Max, and Ultra plans.